A brewery's production assistant runs on Claude Opus 5.5, and its developer wants one chart of why earlier reasoning stops verifying, with few enough bars to read. On the Claude API, preserved thinking ties each `thinking` block to the conversation before it, and an edit to that history is a prefix break. The diagnosis header reports a `pattern` word and a `kind`, and `kind` supplies the grouping by what changed:

| `kind` | `pattern` |
|---|---|
| `system_changed` | `system_rerendered` |
| `tools_changed` | `tool_set_changed`, `tool_schema_changed` |
| `multiple` | `system_and_tools_changed` |
| `blocks_removed` | `rolling_truncation`, `tail_kept` |
| `blocks_replaced` | `compaction_summary` |
| `blocks_modified` or `blocks_removed` | `first_message_rewritten` |

The `blocks_removed` bar needs care, since a rewritten opening message can land there beside the two truncation patterns. Keeping the pattern word as a second label separates them, although for summary-plus-tail compaction that word varies with how much was removed.